### Naming the read permissions under `/v1/compliance/review`

*I guessed `GetComplianceReviewCase` and `ListComplianceReviewNotices` for a policy on Claude Platform on AWS. Are those right?*

No. The read routes for compliance review use IAM actions that start with `Reveal`, in the `aws-external-anthropic` namespace:

| Route | IAM action |
| --- | --- |
| `GET /v1/compliance/review/cases` | `RevealAccountComplianceReviewCases` |
| `GET /v1/compliance/review/cases/{id}` | `RevealAccountComplianceReviewCases` |
| `GET /v1/compliance/review/notices` | `RevealAccountComplianceReviewNotices` |
| `GET /v1/compliance/review/items/{id}` | `RevealAccountComplianceReviewItem` |

Watch the endings: the case and notice actions are plural, the item action is singular, and one action serves both case routes. CloudTrail classifies all three actions as Management events, its category for control-plane operations, rather than Data events.